**Q: After an update, the Code tab in Claude Desktop stopped showing status for our GitLab merge requests, while a colleague's GitHub repos look fine. Which setting would do that?**

Check whether your organization has turned on the managed key `disableNonessentialServices`. Claude Desktop v4.23118.0 (2026-11-05) widened its reach: it also stops the Code tab from reading the status of GitLab merge requests and Gerrit changes. GitHub is not affected, which matches what your colleague sees.

So on v4.23118.0 or later, teams on GitLab or Gerrit lose that status reading in the Code tab while the key is on, even if the configuration itself was never edited.